Restore is the rollback method in self-hosted Claude Managed Agents that puts your database backup back in place so the old release can run. Use it when the old release refuses the database that the upgrade migrated, since the migration itself can't be reversed. The price is data: anything written from the moment the backup started onward is gone. The other method, a redeploy, loses no records but needs an old release that accepts the migrated database.